`directory` is a marketplace source type in Claude Code's `extraKnownMarketplaces` setting. It takes a `path` field holding a local filesystem path. Two uses are intended: development, and a plugin marketplace that your organization deploys to each machine. It differs from the `file` type, which also takes `path` but points to a `marketplace.json` file.